Priya, a frontend developer, left a long Claude Code conversation open in the VS Code extension's chat panel while she went to a planning meeting. When she came back, she found an unfamiliar line in the chat and worried that something had broken:

```text
Compacted using a summary written while you were away · turn off with "idleCompaction": false in settings.json
```

Nothing is wrong. This notice comes from idle compaction, the Claude Code feature that compacts a long conversation after you step away from it. In the VS Code chat panel and in the desktop app, the message means Claude Code swapped the earlier part of the conversation for a summary, and Claude now works from that summary. The notice requires no action from her, and she can type her next message and keep going.